An engineer on a tutoring platform wants to save time, so she pastes the storage template shown in Anthropic's documentation into a file and prepares to deploy it in a school network's AWS account. The header even explains how to deploy, which makes it look ready.

That published copy of the Enterprise Frontier Safeguards (EFS) CloudFormation template exists for review only. It shows each role's full policy, but `o-xxxxxxxxxx` appears where Anthropic's AWS organization ID belongs, so a setup built from it fails **Test setup**, the Claude Console's check of the bucket and roles. Copying a trust policy out of it is ruled out as well.

She can read the published copy to see what the roles are allowed to do. What gets deployed is the file the Claude Console provides in the **Connect storage** dialog box's Create in AWS step, run exactly as it is.